**Is Claude's effort a number, like 0 to 1? I can't work out what to pass in Python.**

It's a string. With the Anthropic Python SDK, you put it under the `effort` key of the `output_config` argument to `client.messages.create`:

```python
import anthropic

client = anthropic.Anthropic()
response = client.messages.create(
    model="claude-opus-5-6",
    max_tokens=16000,
    output_config={"effort": "xhigh"},
    messages=[{"role": "user", "content": "Should we split our monolith?"}],
)
```

Effort governs how many tokens Claude spends on a response. Anthropic's example for comparing levels loops over five values: `"low"`, `"medium"`, `"high"`, `"xhigh"` and `"max"`. Levels differ by model, so when you loop over them yourself, remove any value that your chosen model lacks.